# Questions Owners ask before creating an MCP tunnel in Claude Enterprise

**What does my organization need first?**
It needs the Enterprise plan, an Owner (either the Owner or the Primary Owner role), and a location in a supported region. Access to MCP tunnels is requested from your Anthropic account team. API key creation also has to be turned on, since an Owner can't create a tunnel's tokens without it.

**We already have a tunnel. Is it from the research preview?**
Open its page in claude.ai. A research preview tunnel shows a **Beta** badge or **Beta token**, or it has no **Connect tokens** section. If any of these applies, read "Upgrading from research preview" before you begin a new setup.

**Can I rename a tunnel?**
No. The name that you enter after clicking **Create tunnel** under **Organization settings > Tunnels** is permanent.

**Which values identify the tunnel?**
There are two: the **Tunnel ID**, which starts with `tnl_`, and the **Domain**, which has the form `abc123.tunnel.anthropic.com`.

**How long does a connect token last?**
You select its lifetime under **Expires in** when you click **Create connect token** and name it. The token is displayed once, so copy it then and write down its expiry date. Any tunnel client that connects with it can receive any request for the tunnel.

**Do I always need a setup token?**
Skip it when the engineer who deploys the tunnel stack uses their own certificates. Otherwise, click **Create setup token** under **Setup tokens**. It is shown once and expires after 1 day, unless you select 7 days under **Expires in**. Whoever holds it can add or revoke a certificate authority (CA) on the tunnel.